**Q: Wording isn't my strength. When my Claude agent has been silently calling tools, what should the reminder itself actually say?**

**A:** Anthropic's example for the Claude API uses a single sentence: "The user hasn't heard from you in a while: say in a few words what you're doing, then continue." It asks for a brief update and tells Claude to carry on afterward. In Python:

```python
REMINDER = (
    "The user hasn't heard from you in a while: "
    "say in a few words what you're doing, then continue."
)
```

The example, written for `claude-opus-5-6`, sends this text after five silent steps as a turn-scoped system message: `"role": "system"` with `"clear_at": "next_user_message"`, a beta instruction that expires at the next user message.